A freelance consultant has pieced together a shell script that inspects one item attached to a client's agent session. His version and beta header values came from memory, and he wants to replace them with ones known to go with this call.

The call is Get Session Resource, a beta endpoint of the Claude API for Managed Agents sessions. Its example requests pair two headers:

```bash
-H 'anthropic-version: 2026-10-21' \
-H 'anthropic-beta: managed-agents-2026-04-01'
```

The dates differ, which makes them easy to swap by mistake: `2026-10-21` is the value of `anthropic-version`, while `managed-agents-2026-04-01` is the value of `anthropic-beta`. The pair is identical in the examples for the direct Claude API, Claude Platform on AWS and Google Cloud (Anthropic managed). He stores both values once at the top of the script and reuses them on `GET /v1/sessions/{session_id}/resources/{resource_id}`.